**Telling scan project state changes apart in the Compliance API**

Code that sorts updates to Claude Code Security scan projects has ten strings to handle. They are `"created"`, `"migrated"`, `"archived"`, `"unarchived"`, `"paused"`, `"unpaused"`, `"resumed"`, `"billing_pause_lifted"`, `"settings_updated"` and `"unspecified"`. Note that `"unpaused"` and `"resumed"` are separate values. Each describes the state change applied to the project named in `scan_project_id`. The string is found in the `action` field of the `claude_code_security_scan_project_updated` activity, listed by `GET /v1/compliance/activities`.